**Q: Any way to make Claude Code's sandbox prompt me before a command opens certain paths?**

There is, starting with Claude Code 2.1.354, which added the `sandbox.filesystem.ask` setting. It lists paths that sandboxed commands can't open until you allow them. A path on that list stays closed to sandboxed commands until you grant access on a prompt.

The same release also improved sandbox permission prompts in fullscreen mode: you can answer by clicking a choice as well as by pressing its keys.